Two engineers on a travel-booking team disagree. Hana thinks a handful of clear labels on their MCP tools is enough. Marcus has sketched dozens of fine-grained categories and wants room to add more. Each assumes the protocol's community already sides with them.

The MCP Tool Annotations Interest Group, which explores tool annotations in the Model Context Protocol, records this exact tension in its charter as an open question: what is the right level of granularity, a few well-defined hints or a richer, extensible vocabulary? The current set that the group assesses has four hints: `readOnlyHint`, `destructiveHint`, `idempotentHint` and `openWorldHint`. Hana and Marcus can each write up concrete booking scenarios for the group, which grounds annotation decisions in practical needs. It then produces recommendations for Working Groups or SEP authors, while actual specification changes happen through the SEP process.